A recipe-planning app is meant to tell cooks what Claude is working on while it builds a weekly menu. The developer set `thinking.display` to `"titles"` and sent the beta header `thinking-display-titles-2026-12-01`, yet no status lines show up. The backend waits for the complete Messages API response rather than streaming it.

The missing stream explains the symptom. Thinking titles are beta status lines delivered while Claude thinks, and a request that doesn't stream is one that can't get them. Whenever a request can't get titles, the Claude API handles the display value `"titles"` as though it were `"omitted"`.

The fix is to stream the call. In the Python SDK, that means `client.beta.messages.stream(...)` with the same `betas` and `thinking` arguments, reading titles from events whose type is `"thinking"`.